**Side-by-side comparison: prompting Claude Haiku 5.5 and Claude Sonnet 5.5**

An application that sends some requests to Claude Haiku 5.5 and others to Claude Sonnet 5.5 has two Anthropic prompting guides to consult. Each measures its model against a different predecessor. The Haiku 5.5 guide describes differences from Claude Haiku 4.5, and the Sonnet 5.5 guide describes differences from Claude Sonnet 5.

| Theme | Claude Haiku 5.5 guide | Claude Sonnet 5.5 guide |
| --- | --- | --- |
| Effort | Effort levels | Effort calibration |
| JSON | JSON output with your own tools | JSON output on reasoning tasks |
| Coding | Verification on coding tasks | Verification on coding tasks |
| Interruptions | Mid-turn user messages | Mid-turn user messages |
| Refusals | Safeguard refusals | Safeguard refusals |
| Chat | System prompt adherence in chatbots | Tool use in chat |

Several topics are listed for only one of the two. For Claude Haiku 5.5, these are search and early stopping in long agent prompts. For Claude Sonnet 5.5, they are initiative and scope, running without up-front thinking, user-facing progress updates, tool-call handling, and complex visual inputs.

A matching topic name in both columns is no reason to copy a fix from one prompt into the other. Anthropic's general prompting techniques hold for current Claude models unless a technique names a model, and one that does name a model should be treated as measured there. Suppose a technique for mid-turn user messages names Claude Sonnet 5.5. Before adding it to the Claude Haiku 5.5 prompt, test it on Haiku 5.5 with your own evaluations. The same step applies in the opposite direction, when advice that names Haiku 5.5 looks useful for Sonnet 5.5.